**Q: My team keeps hitting their seat limits in Claude halfway through a project. We're on an Enterprise plan with Standard and Premium seats. Are they just stuck once that happens?**

They don't have to be. Seat-based Claude Enterprise plans, the legacy plans with Standard and Premium seats, support usage credits. With usage credits enabled, team members can carry on working after they've reached the usage limits included in their seat's flat monthly fee.

Enabling them is an Owner's action, so ask an Owner of your organization if you don't hold that role. For a member on a Standard seat, an Admin or above can also reassign them to Premium in **Organization settings > Members**, which raises their usage limits.